**New to this: we run Claude on Amazon Bedrock from three AWS accounts. Where do user profiles get created, and what has to happen before we send IDs?**

Create them in an organization on the Claude API. The alternative is to create them on Claude Platform on AWS. Either way, the user profiles, which attribute requests to your end customers, live in an Anthropic organization outside Amazon Bedrock.

Before sending IDs, link your accounts. Each AWS account that sends user profile IDs to Amazon Bedrock must be linked to the organization that creates the profiles. If all three of your accounts will send IDs, all three need their own link to that organization. Pick it carefully, since you can't unlink an account yourself.